Found a bug in the Anthropic Go SDK, or have a question or suggestion about this Go library for the Claude API? Open an issue in the GitHub repository that also holds its source code, `github.com/anthropics/anthropic-sdk-go`. When what you need is the Go package documentation, the address is a different one and ends in `/v2`: `pkg.go.dev/github.com/anthropics/anthropic-sdk-go/v2`.